**Where code execution container time shows up in per-profile usage**

Code execution container time is metered outside requests, so a Linked billing app (Claude Platform OAuth, beta) looking at usage by customer won't see it under a customer's user profile. The same holds for usage that never named a profile. When the Usage and Cost Analytics API groups results by `user_profile_id`, both kinds are reported in a row whose `user_profile_id` is null.